**I'm new to Claude Managed Agents. I have the event stream open in Java, but how do I just print what the agent says?**

Look for agent message events and print their text blocks. In the Anthropic Java SDK, where Managed Agents is under the beta namespace, test each event with `isAgentMessage()`, convert it with `asAgentMessage()`, and walk its `content()`. Calling `block.text()` with `ifPresent` prints only blocks that hold text.

```java
try (var stream = client.beta().sessions().events().streamStreaming(session.id())) {
    for (var event : stream) {
        if (event.isAgentMessage()) {
            event.asAgentMessage().content().forEach(block ->
                block.text().ifPresent(textBlock -> System.out.print(textBlock.text())));
        }
    }
}
```

Iterating `stream` this way requires SDK 3.3.0 or later. A complete loop also handles other events, such as tool calls and idle status.